**Code review: comments on a hand-written Claude agent loop**

The pull request adds an agent on the Claude Messages API with a large tool catalog. Several pieces rebuild things that Anthropic's SDKs or the API already provide.

**Comment 1, the loop.** This code detects tool calls, executes them and returns results by hand. The tool runner is an SDK helper for that job: it runs your tools when Claude calls them and sends the results back.

**Comment 2, the logging wrappers.** Every call site has its own before-and-after logging. SDK middleware is a hook in the Anthropic SDKs that executes your code before each request goes out and after its response comes in, so the logic can live in one place.

**Comment 3, the catalog.** All tool definitions are loaded for every task. The tool search tool lets Claude search the catalog and load only the definitions it needs.

**Comment 4, the report export.** The whole agent waits on this slow tool. With async tools in the Messages API, the application answers the call right away, Claude keeps working, and the real result is sent once it is ready.

**Comment 5, the notes feature.** The memory tool lets Claude store and read information across conversations in a directory of memory files. The SDK memory tool helpers handle its interface and tool-use loop, which leaves storage as the only part we supply.

**Comment 6, the system prompt line "always call the lookup tool".** Forced tool use is the feature that makes Claude call a tool, or one named tool, in place of a direct answer.